**I'm new to the API. I just want the summary, but I'm worried Claude will open with a chatty intro line first. Is there a simple fix?**

Add the sentence "Do not preamble." to your prompt. The Claude Cookbook guide "Summarization with Claude" (August 2024) does this in its multi-shot (example-based) Python prompt for `claude-sonnet-5-5`:

```python
prompt = f"""Summarize the following text in bullet points. Focus on the main ideas and key details:
{text}
Do not preamble. Wrap your entire summary in <summary></summary> tags.
"""
```

A preamble is the conversational lead-in that comes before the actual answer, and the instruction is often a good way to hold the output to the answer alone. It carries particular weight when your prompt has few other instructions shaping the reply. In the guide's full prompt, three example summaries follow these lines.